A chess-coaching startup may move its game-analysis agents from the Claude API to AWS or Google Cloud, and the lead developer wants to confirm that per-session spending limits will still be available after the move.

Those limits are session budgets, hard spend ceilings set at session creation, and they are part of Claude Managed Agents. The feature is in beta under the header `managed-agents-2026-04-01` on three platforms: the Claude API, Claude Platform on AWS and Claude Models on Google Cloud (Anthropic managed). Any of the three suits the move, and supported models include `claude-opus-5-6`, `claude-sonnet-5-6` and `claude-haiku-5-5`.

Sessions are stateful resources, so a transcript persists until the developer deletes it, and old game analyses remain until then. Managed Agents is not eligible for zero data retention (ZDR), except for self-hosted Managed Agents under Legacy ZDR.